**Q: What does an MCP event definition look like in Python, and what do I return when there's no cursor yet?**

SEP-3415, the MCP Events Extension (created 2026-10-05), gives this non-normative Python example, which wraps Gmail's history API:

```python
@server.event(
    name="email.received",
    description="New email arrives",
    input_schema={ ... },
    payload_schema={ ... },
)
async def check_email(context, arguments, cursor):
    if cursor is None:
        current = await gmail.history().get_current_id()
        return EventResult(events=[], cursor=current)

    history = await gmail.history().list(startHistoryId=cursor)
    events = []
    for msg in history.messages:
        if matches_arguments(arguments, msg):
            data = {"messageId": msg.id, "from": msg.sender, ...}
            events.append(Event(name="email.received", eventId=msg.id, data=data))
    return EventResult(events=events, cursor=history.historyId)
```

The cursor marks a position in the upstream feed. When it is `None`, the function bootstraps by returning the current position and an empty event list. Otherwise it queries the upstream from the cursor, keeps the messages that match the subscription arguments, and returns them with the new cursor, `history.historyId`.